**What `httpx2` changes for users of the `anthropic` Python SDK 1.x**

`httpx2` is a maintained fork of `httpx` with a compatible API: the classes are the same and so is their behaviour. The `anthropic` Python SDK uses it from version 1.x. The switch affects only `httpx` objects that cross the SDK boundary, either handed to the SDK or received from it. Plain values are untouched, so this client needs no edit:

```python
from anthropic import Anthropic

client = Anthropic(timeout=30.0, max_retries=3)
```